**Okay, my skill folder is in `~/.claude/skills/` and Claude Code is running. How do I actually get it to fire? And what if nothing happens?**

You can test it two ways. One is to describe a task that falls within the `description` in your `SKILL.md` frontmatter and watch whether Claude uses the skill unprompted. The other is to invoke it yourself by typing a slash and the skill's name, such as `/my-skill`, which runs it directly. If Claude doesn't reach for the skill on its own when you describe a matching task, rewrite the description, because that field is what Claude reads when deciding whether a skill applies.